**Q: Every single turn fails on our self-hosted Claude Managed Agents server. We send model calls through a gateway. Where do I even start?**

Start with two things: the model gateway's address and its credential. The model gateway is the service that your self-hosted Claude Managed Agents server sends its model calls through, and those two values are the first checks when all turns fail, short and long alike.

Once both look right, open the gateway's own log. It can show that the gateway refuses part of the request, which means it has to be brought in line with the model gateway requirements. A gateway that refuses streamed calls also makes every turn fail for as long as streaming is on.